**Prompt tuning through schema descriptions: any side effects?**

*I'm A/B testing the wording of field descriptions in my JSON output schema for Claude structured outputs. Types and keys stay identical. Is that free, performance-wise?*

Not entirely. The Claude API compiles a JSON output schema before Claude starts running, and each reworded `description` counts as a schema change, so every variant you test triggers compilation. With a large schema, that step can add latency to the request.

Keep this in mind when you compare timings between variants. Going back to a wording you already used doesn't guarantee that the step is skipped, because compilation can also happen again for a schema that hasn't changed at all.